**Seeing calls a plugin's mod allowed past the permission check**

A mod in a Claude Code plugin can allow tool calls that go beyond an eval run's own permission check. From Claude Code v2.1.327 onward, `claude plugin eval` reports such recorded calls in its JSON result: tools for the calls that ran are named in `approved`, and tools for calls recorded as refused are named in `refused`. Both belong to `cases[].arms.with[].pluginHookApprovals`, which shows up when a run recorded calls of this kind.